**Which ID to pass for self-hosted work calls in Go**

Code that handles an environment's self-hosted work through the Anthropic Go SDK has to pass the right ID after the context, and both IDs are plain strings. Five beta methods expect the work ID there: `Get`, `Update`, `Ack`, `Heartbeat` and `Stop`. That holds even though a path such as /v1/environments/{environment_id}/work/{work_id} also names the environment. The other three, `List`, `Poll` and `Stats`, expect the environment ID. All eight live under `client.Beta.Environments.Work`.

```go
// pollParams is an anthropic.BetaEnvironmentWorkPollParams
work, err := client.Beta.Environments.Work.Poll(ctx, environmentID, pollParams)

// getParams is an anthropic.BetaEnvironmentWorkGetParams
work, err = client.Beta.Environments.Work.Get(ctx, workID, getParams)
```